Over 50 use cases across creative, strategy and technical teams, and proposal development that ran 40% faster: Anthropic reports both of these results for one Claude Enterprise customer. The customer is TRY, Norway's largest communications group, and the figures appear in Anthropic's case study titled "TRY accelerates creative excellence with Claude."